The growth-pulse skill in Anthropic's small-business plugin, kept in the GitHub repository anthropics/knowledge-work-plugins, includes a reference file at `small-business/skills/growth-pulse/reference/gotchas.md`. That file catalogs "failure modes that produce confidently wrong growth advice." It gives a practical reason for the list: business owners move real budget based on the pulse, the growth report the skill produces, so a mistake that sounds plausible costs them money.